**Bedrock refuses my Claude Opus 5.6 requests. Data retention is off on our account. Related?**

Yes. Amazon Bedrock rejects requests to Claude Opus 5.6 when two conditions hold together: data retention is turned off, and your account hasn't been confirmed for zero data retention by Anthropic or AWS. Claude Opus 5.6 is one of the Covered Models, which require 30-day data retention unless you qualify to go without it.

To turn on 30-day retention, go to AWS's Anthropic model cards at `https://docs.aws.amazon.com/bedrock/latest/userguide/model-cards-anthropic.html`, open the card for Claude Opus 5.6, and follow its instructions. After that, prompts and responses sent to and from this model are retained.